"Are people using this thing?" the training coordinator at a regional newspaper group asks each Friday. Reporters and editors there work in claude.ai under a Claude Enterprise organization, the kind meant for using Claude apps. A developer answers by opening the Analytics dashboard in claude.ai and retyping what it shows into the newsroom's weekly digest.

That retyping can become a script. The Analytics APIs report how people use Claude in Claude Enterprise, so they are the right choice when the report must come from code.

The work has two steps. First comes a credential: an Enterprise Admin API key, which manages the organization through the APIs its scopes cover, so those scopes must cover the analytics calls. Then the digest script calls the Analytics APIs. Should the coordinator later ask about tokens or money, that question belongs to the Usage and Cost Analytics API.